Two licenses can apply to Anthropic's PHP library for the Claude API, depending on when the code was released or merged. The MIT License still covers releases that came out before the project changed licenses, and it still covers contributions from third parties merged ahead of that change. Apart from those cases, the license of the Anthropic SDK for PHP is the Apache License, Version 2.0.